How does a Rust program tell one piece of agent activity from another? A developer of a spreadsheet-cleanup service has opened the stream of a Claude Managed Agents session (beta) and now needs separate handling for replies, tool calls, errors and the end of the run.

Each item is a variant of `BetaManagedAgentsStreamSessionEvents`, pulled with `stream.try_next().await?` and sorted with `match`. A final `_ => {}` arm covers the variants that the service does not handle.

```rust
use anthropic::types::beta::sessions::events::BetaManagedAgentsStreamSessionEvents as Event;

let mut stream = client.beta().sessions().events().stream(&session.id).await?;
while let Some(event) = stream.try_next().await? {
    match event {
        Event::SessionError(event) => eprintln!("Session error: {:?}", event.error),
        Event::SessionStatusTerminated(_) => break,
        _ => {}
    }
}
```

This skeleton still needs arms for `AgentMessage` (replies), `AgentToolUse`, `AgentMcpToolUse` and `AgentCustomToolUse` (tool calls), `UserToolConfirmation` and `UserCustomToolResult` (confirmations and results reported by the server), and `SessionStatusIdle`, where the loop breaks unless the stop reason is `"requires_action"`.